**Q: I added the `file/claude` exporter to my collector config and saved it. How can I tell it's working for Claude Desktop?**

Saving the configuration isn't the last step: restart the OpenTelemetry Collector. Then have someone run a task or a Code session in Claude Desktop on third-party (3P). After that activity, `/var/log/claude-otlp/logs.jsonl`, the path set for the `file/claude` file exporter, gains lines of OTLP JSON. OTLP is the OpenTelemetry protocol.

The folder `/var/log/claude-otlp` has to exist before the restart, and the collector's account needs write access to it. If the file gains no records after a task or Code session, check the `otlpEndpoint` key, which holds your collector's address, and the collector's own log.